# Effort and model choice on the Claude API: two different levers

Two settings on the Claude API look similar because both trade spending against how hard a problem gets worked. They act on different things.

The `effort` parameter governs how many thinking and tool-use tokens a model spends on a problem. The model itself stays the same. Turning `effort` down reduces output tokens and the number of turns an agent takes, while the underlying capability remains intact. Its role grows on those Claude models where thinking cannot be switched off at all, since `effort` is then the main control over what reasoning costs.

The model string works at another level. Replacing it alters the price of each token and also the intelligence ceiling, meaning the upper limit of what the product can do. For that reason, cost tuning begins with `effort` on the baseline model (the one that the product already runs and has measured), and a model swap comes afterward.

| | Lower `effort` | Swap the model string |
|---|---|---|
| Model that runs | Unchanged | Different |
| What moves | Thinking and tool-use tokens, turns | Per-token price |
| Capability | Kept intact | Intelligence ceiling changes |

A price list alone cannot predict the result of a swap, because per-token price is not per-task cost. An agent pays for every turn it takes. A more capable model, or a newer one, that reaches the answer in fewer turns can cost less end to end even when its tokens cost more. The useful measurement is dollars per completed task on an eval, recorded next to the pass rate.